A graduate student named Elias is entering a business case competition. Claude has handed him a polished deck with a market size built up from smaller figures, and he is tempted to paste the headline number straight into his pitch because it looks finished.

The recommended practice for market sizing in Claude Cowork, a workspace in Claude, is to triangulate the estimates first. That means cross-checking the bottom-up calculations against analyst reports. Elias can open the Excel workbook to see how the total was calculated, consult the Markdown source document for the cited data points if he requested one, and compare the result with what analysts report for the same market. The division of labor is that Claude surfaces the data and the user decides what it means, so interpreting any gap between the figures is Elias's call.